To keep the original `baseline` and `v1` results untouched, the support-desk as-tool run in Anthropic's single-agent-loop-kit wrote its reruns under fresh variant names. The reruns covered two eval tasks, t01 and t10, at 4 reps each. They were requested by the person at the first check-in on 2026-10-09, came before the decision to keep `diagnostics` as a tool, and finished with 0 harness errors. The rerun from `main` was named `baseline-t01-t10`, and the one from the `as-tool-diagnostics` branch, which carries the change, was named `v1-t01-t10`.